**If we pick a certificate option for our Claude Enterprise MCP tunnel now and regret it in six months, how hard is it to switch?**

You can switch, but plan for another install. Changing the certificate option of a running install means doing a second install, which replaces the first.

There are three options to move between: a setup token, your own certificate authority (CA), and your own server certificate. As an example, say you start on a setup token and later want several clusters to share one CA, which a setup token doesn't allow. You would install the tunnel stack a second time with your own certificates, and that install would replace the original.